Moving a workspace from one bucket to another is permitted on Claude Platform on AWS, while giving up the bucket altogether ends Enterprise Frontier Safeguards (EFS, beta) for that workspace. For this reason the step counts as only partly reversible. The bucket should also be intended for a single Anthropic organization from the start. The step in question is called customer-owned storage.